**Here's a weird one. My agent follows a skill nicely at first, then deep into a long chat it seems to forget it, and nothing shows up in the logs. My agent summarizes old messages when the window gets full. Related?**

It could well be. If your agent truncates or summarizes older messages as the context window fills, it should exempt Agent Skills content from that pruning. Skill instructions are durable behavioral guidance, and they need to stay effective for the whole session.

Losing them partway through produces no visible error, which matches your empty logs. The model carries on working, just without the specialized instructions the skill supplied, so performance degrades silently. Check whether your summarization step removes the message that delivered the skill's content.